Sending an API key as a bearer credential does not turn it into an OAuth token, and part of the Claude Admin API accepts only OAuth. The API takes a key in either `x-api-key` or `authorization: Bearer` for most organization management calls, but service accounts, federation issuers and federation rules refuse keys altogether. Their paths are `/v1/organizations/service_accounts`, `/v1/organizations/federation_issuers` and `/v1/organizations/federation_rules`, and each needs an `org:admin` OAuth token. The SDKs and the `ant` CLI read that token from `ANTHROPIC_AUTH_TOKEN`, but they use the API key when `ANTHROPIC_API_KEY` is also set.